`GetWebhook` and `GetVault` are read actions in the `aws-external-anthropic` AWS IAM namespace that Claude Platform on AWS uses for access control, and both stop short of returning secrets. `GetWebhook` authorizes `GET /v1/webhooks/{id}`, whose response holds the webhook's metadata and leaves out the signing secret. `GetVault` authorizes reading a vault and its credentials, but a credential's secret fields never appear in what it returns. In both cases the secret is write-only.